**Q: Does the thing that executes my eval cases against Claude have to be Python? We drive all our internal tooling from a CLI.**

It doesn't. That piece is the runner, the part of an eval that sends each input example through your Claude-powered app. A plain Python script is the usual choice, but a CLI, a pytest suite, or whatever else fits your stack is equally acceptable.

The `/claude-api build-eval` workflow in the `claude-api` skill follows the rule of not imposing a framework. Claude reads how your codebase is already structured and fits the eval into it. For a team whose tooling already lives behind a CLI, a runner built as a CLI is a natural fit.